**Our webhook receiver verifies signatures on Claude Security messages. My understanding is that the move to the latest version breaks that check unless we update it. True?**

Yes, for webhooks other than Slack webhooks. With the move to the latest version of Claude Security, those webhooks get a new signing secret and a new signature format. Any receiver that checks signatures has to be updated, or its messages are dropped. Because both the secret and the format change, the update should account for both. Slack webhooks are the exception to this change. Anthropic gave this warning in the Claude changelog entry dated November 23, 2026, which announced that the earlier version of Claude Security was retired.